**Do we have to leave Anthropic's verification access in our cloud forever after linking?**

No. You can remove it at any time. Open the account's page in Anthropic's Verification Portal and follow the instructions under **How to revoke**.

Verification access is what your cloud admin granted during linking. On AWS it is the `AnthropicVerification` role, on Google Cloud it is read-only access to the project's basic details and IAM policy, and on Microsoft Azure it is the Reader role on the subscription. The account remains linked after you remove it. For an AWS account or a Google Cloud project, refreshing the linked account is unavailable until you grant the access again.